Moving a Claude Code session between the cloud and a terminal remains possible for a developer whose repository lives on GitHub Enterprise Server rather than github.com. On Team and Enterprise plans, where GitHub Enterprise Server support is offered, these are called teleport sessions, and the flag that performs the move is `--teleport`.